Ingrid is building a help-desk view for a veterinary clinic, where staff browse the clinic's Zoom Mail messages, open one, send a reply and delete junk. She is deciding which permissions her app has to request.

For the core Messages endpoints, the granular scopes reference in the Zoom plugin for Claude (Anthropic's knowledge-work-plugins repository) lists these granular OAuth scopes, the permission strings per endpoint. Each also has an `:admin` variant listed.

- Create a new email: `email:write:msg`
- Get the specified email: `email:read:msg`
- List emails from the mailbox: `email:read:list_msgs`
- Send out an email: `email:write:send_msg`
- Delete an existing email: `email:delete:msg`
- Update the specified email: `email:write:modify_msg`

The last row is easy to guess wrong. Updating an email is a `write` scope named `modify_msg`, whereas updating a draft in the same reference uses `email:update:draft`.